**The Cloud environment selector in a scheduled task**

**Cloud environment** is the control that leads to network settings for a Claude Code cloud scheduled task (research preview). Go to claude.ai/code/routines, click the task, open the menu next to its name and select **Edit**. Find **Cloud environment** below **Trigger**, or under **Advanced settings > General**. Click the cloud icon showing the environment's name, hover over the environment and click its settings icon. An organization-shared environment opens read-only there, so an Owner changes its network access from the **Cloud environments** page in admin settings. These steps don't apply under the unified HIPAA configuration.